**Got `pause_turn` from code execution. Did my request fail?**

My Messages API call with the code execution tool came back with `stop_reason` set to `pause_turn` and no final answer. I'm treating it as an error and starting over from scratch. Is that right?

**Answer:** You don't need to start over. A `stop_reason` of `pause_turn` means the API paused a long-running turn, and you can resume it. Take the content of the paused response and send it back as an assistant message. Include the same tools as in the original request, for example this list in Python:

```python
TOOLS = [{"type": "code_execution_20260120", "name": "code_execution"}]
```

Pass it again as `tools=TOOLS`, and Claude continues the turn.